**Q: So if Claude's review turns up something serious the PR is blocked automatically, and a clean review means it's approved?**

A: Neither happens by itself. In the PR review play of Anthropic's AI-native SDLC playbook, Claude's findings do not approve or block a pull request on their own. The tech lead sets the human threshold, and branch protection still requires approval from a code owner. Gating on findings is possible, but someone has to set it up. The check run publishes its severity counts as a machine-readable tally, and a platform engineer who wants merges gated on findings can read those counts.